# Decision guide: what to list in `availableDisplayModes` for an MCP App in Claude

Each view of an MCP App (one rendered instance of its UI in Claude) can declare its display modes by passing `availableDisplayModes` in the second argument of the MCP Apps SDK's `App` constructor. On the web and in Claude Desktop, `inline` means the conversation, and `fullscreen` covers the side panel and full screen. The side panel isn't available in every organization or conversation.

**The view works small and large.** List both modes, as in this TypeScript:

```ts
const app = new App(
  { name: "example-app", version: "1.0.0" },
  { availableDisplayModes: ["inline", "fullscreen"] }
);
```

Passing no list has the same meaning, because Claude then treats the view as supporting both modes.

**The view belongs in the conversation.** Leave `fullscreen` out, as in `["inline"]`. Claude puts no expand button above the view and doesn't move it out of the conversation automatically. An empty list produces this behavior too, so an empty list and a missing list are not equivalent.

**The view is only useful when large.** List `["fullscreen"]` without `inline`. The conversation then holds a card where the view would be. A user who opens the card gets the view in the side panel, or full screen where the panel can't open. Claude also tries to open the view in the side panel with no click when it calls the tool. This choice has a cost: the view can stop running behind its card, such as when the user hasn't seen it yet or after it requests `inline`, and the next load starts from your HTML.

**You want the side panel by name.** Use `fullscreen`. A value that the MCP Apps SDK doesn't define, such as `sidebar`, prevents the view from starting.